**Q: Diffing the two `messages.create` calls in the first step of Claude's tool agent tutorial. Apart from the conversation, does any setting change between them?**

None does. Ring 1 of "Build a tool-using agent", the single-tool, single-turn Python program, sends identical settings on the initial request and on the follow-up that returns the tool result. Only `messages` differs:

```python
client.messages.create(
    model="claude-opus-5-6",
    max_tokens=1024,
    tools=tools,
    tool_choice={"type": "auto", "disable_parallel_tool_use": True},
    messages=messages,
)
```

In this sketch `tools` is the list of tool definitions. `messages` holds just the user's request the first time, and on the second call it also holds Claude's earlier response and the `tool_result` message. The `tool_choice` value appears on both calls.